**Round 5 of my Claude hill-climb: train went up, test came in below round 3's best. What changes in `_state.json`?**

Only the round number. `_state.json`, the state file of the `/claude-api hillclimb` loop, gets its round number updated after every round regardless of the outcome. The `best` entry follows a stricter rule: it changes only when this round's test score beats the current best. Since round 5's test score is lower than round 3's, `best` stays on round 3.

The train gain doesn't count toward that decision. Train cases are the ones whose transcripts you read while iterating, so improvement on them is part of the process. The figure that matters at the end is the test-set delta against the starting point.